**Q: Can my MCP server give the model two shopping carts at once if the cart lives in the session?**

No, and that limit is one of the arguments in SEP-2567, "Sessionless MCP via Explicit State Handles" (a Final, Standards Track proposal for the Model Context Protocol, created 2026-03-11). The proposal argues that session state has a cardinality of exactly one per session. Whatever a server scopes to the session, whether a cart, a browser or something else, the model gets exactly one of it. It cannot have two, and it cannot have zero either. The proposal's alternative is an explicit state handle: a creation tool such as `create_basket()` returns an identifier, and later tool calls take that identifier as an argument, so the session no longer fixes the count.